Adopting customer-paid usage doesn't mean adding a beta header to all of your Claude API traffic. Take two Messages API calls from the same back end: the first has a `billing_policy` field and the second has none. Only the first must carry the header. This rule comes from Linked billing, the beta feature of Claude Platform OAuth that lets customers cover usage through their own Claude organizations, and the header that the first call needs is `user-profiles-billing-2026-10-01`.